A warehouse shift supervisor has just worked out next week's loading schedule with Claude. Now he must announce it to the whole dock crew, answer a question that a driver posted earlier, and write privately to one forklift operator. Copying text into another app three times feels wasteful.

With the RingCentral Chat plugin, which connects Claude to RingCentral Team Chat, he can draft, send and reply to messages directly from Claude. This messaging works in two places: teams and direct conversations. The schedule announcement can be drafted and sent to the crew's team, the driver's question can get a reply, and the note to the forklift operator can go in a direct conversation. The plugin's listing in the Claude marketplace groups these abilities under "Messaging & Conversations." The integration is in Beta, so its functionality may evolve with user feedback.